**Q: If I hand our analyst a Claude for Government admin API key for usage reports, what exactly can they see? Can they read people's chats?**

They can't read chats. Neither the Analytics API nor the Compliance API returns conversation content, files, or anything your users type into Claude.

The data does identify individuals, though. An admin API key created in the organization admin portal with **Usage and cost reports** selected can read each member's usage and estimated cost, broken down by the hour, along with that member's name and email address. Your analyst would therefore see who used Claude, in which hours, and at what estimated cost, without seeing what anyone asked or uploaded.